Someone who wanted to lay out a multistep agentic plan and execute it gained a research preview for that purpose on May 28, 2026, named Workflows. The same day, a wider group of users got Auto mode for long-running tasks. Users on the Max plan also saw their default become fast mode on Claude Opus 4.8. All three updates were to one product, Claude Code.